**Q: Can I stop Claude Code from hooking its link scheme into the OS? And can I do it company-wide so people can't switch it back on?**

Yes to both. Claude Code normally registers a handler for `claude-cli://` deep links, the URLs that open a Claude Code terminal session. To prevent that registration entirely, set `disableDeepLinkRegistration` to `"disable"` in `settings.json`:

```json
{
  "disableDeepLinkRegistration": "disable"
}
```

To enforce it across an organization, set it in managed settings instead, so that users cannot re-enable registration.

The setting's scope is narrow: `disableDeepLinkRegistration` covers `claude-cli://` links only. Links in other schemes, such as the VS Code extension's `vscode://anthropic.claude-code/open` or Claude Desktop's `claude://` links, are outside it.